The resource-to-file helper belongs to the Anthropic SDK's client-side MCP helpers. Given a Model Context Protocol (MCP) resource, it produces a file object for upload, whereas the resource-to-content helper produces a Claude API content block. Its name in each language:

- Python: `mcp_resource_to_file(resource)`
- TypeScript: `mcpResourceToFile(resource)`
- C#: `BetaMcp.ResourceToFile(resource)`
- Go: `mcp.ResourceToFile(resource)`
- Java: `BetaMcp.mcpResourceFiles(resource)`
- PHP: `BetaMcp::resourceToFile($resource)`
- Ruby: `Anthropic::Mcp.resource_to_files(resource)`